During code review on an energy-audit report generator, a teammate proposes a shortcut. One utility keeps its own key and bucket and has its own linked Claude workspace, so why tag its requests with any customer identifier?

The tag stays. In Enterprise Frontier Safeguards (EFS), requests carry a user profile ID in both arrangements: when the vendor holds the key and bucket, and when the customer does. A user profile is an API record through which Anthropic can tell one customer's or application's requests apart from the vendor's own requests and from those of its other customers. So the utility's requests go to its linked workspace with the utility's user profile ID, while requests in the vendor's workspace each carry a user profile ID too. Offering EFS to customers is in beta, for companies that Anthropic has approved.